Retention periods in an Enterprise Frontier Safeguards (EFS, in beta) customer-owned storage bucket on Amazon S3 come from lifecycle rules that sort files by type. One group, Transcripts and Safety Case summaries, expires at 28 days, and the earlier versions of those files are deleted 3 days later. Every remaining Safety Case file, your team's responses among them, expires at 2,555 days, which is about 7 years. An earlier version of one of these longer-lived files is kept for 2,555 days too, counted from when it stops being the current version.